`client.beta.messages.tool_runner` in Claude's Ruby SDK is called with `model:`, `max_tokens:`, `tools:` and `messages:`, and it needs no stream parameter. Streaming begins when you call `each_streaming` on the resulting beta tool runner. Its block receives a stream, and a `case` on each event prints `event.text` or `event.partial_json` according to the event's class. `CalculateSum` is a tool class defined earlier.

```ruby
runner = client.beta.messages.tool_runner(
  model: Anthropic::Model::CLAUDE_OPUS_5_6,
  max_tokens: 1024,
  tools: [CalculateSum.new],
  messages: [{role: "user", content: "What is 15 + 27?"}]
)

runner.each_streaming do |stream|
  stream.each do |event|
    case event
    when Anthropic::Streaming::TextEvent
      print event.text
    when Anthropic::Streaming::InputJsonEvent
      print event.partial_json
    end
  end
  puts
end
```